The advisor tool, which lets an executor model consult an advisor model mid-generation, is in beta on the Claude API for both the Messages API and Managed Agents. The two APIs support the same models: Claude Fable 5.2, Mythos 5.2, Fable 5.1, Mythos 5.1, Fable 5, Mythos 5, Mythos Preview, Opus 5.6, Opus 5.5, Opus 5, Opus 4.8, Opus 4.7, Opus 4.6, Sonnet 5.6, Sonnet 5.5, Sonnet 5, Sonnet 4.6, Haiku 5.5 and Haiku 4.5.